The `update` skill belongs to the productivity plugin in Anthropic's GitHub repository anthropics/knowledge-work-plugins. It syncs tasks and refreshes the plugin's workplace memory from the user's current activity. Its description names four situations for using it: pulling new assignments from a project tracker into `TASKS.md` (the plugin's markdown task list), triaging stale or overdue tasks, filling memory gaps for unknown people or projects, and running a comprehensive scan to catch todos buried in chat and email.